`/slack:standup` is a slash command in the Slack plugin for Claude Code, which is kept in Anthropic's `knowledge-work-plugins` repository. It generates a standup update based on the user's recent Slack activity. Unlike the plugin's other four commands, which expect a channel name, a topic or a list of channels, it takes no argument and is typed on its own:

```
/slack:standup
```